**Asking about the problem before accepting the solution**

A user proposes AI-powered search and is first asked what problem users actually have. On learning that support tickets about "can't find X" are the #2 category, the reply calls it "a discovery problem, not necessarily a search technology problem." Several distinct approaches follow, assumptions get challenged, and the cheapest experiment for testing the riskiest assumption is proposed. This sequence is an illustrative workflow, given in the README of Anthropic's Product Management plugin to show its `/brainstorm` command.